**`$.http.fetch` for audit output in Claude Code mods**

`$.http.fetch` is the mods API method a Claude Code policy mod calls to send its audit lines somewhere other than the debug log. A policy mod is an organization's own code-running plugin that watches or refuses what other mods do. Place the call inside the mod's `tool.call` hook, which runs for each tool call, and its `fs.write` hook, which receives other mods' `$.fs.write` calls.